**Haven't written a system prompt or picked tools yet. Can I still create an agent in Claude Managed Agents to try things out?**

You can, since CreateAgent requires only two fields: `name`, a string of 1 to 256 characters, and `model`. This body is complete:

```json
{
  "name": "Scratch agent",
  "model": "claude-opus-5-6"
}
```

The `model` field has two forms. The bare string above names the model and nothing more. The object form carries the model in `id` and adds three optional settings, `speed`, `effort` and `inference_geo`, so its shape is `{id, speed?, effort?, inference_geo?}`. Use the object once you need any of those three. Managed Agents is in beta, and the Python and TypeScript method `client.beta.agents.create` sets the `managed-agents-2026-04-01` header for you.